Beatriz, a new hire at a logistics company, created a daily job on her laptop to summarize open pull requests. Her manager asks which model writes the summaries. All she remembers is that the model menu read **Default · Set by admin**, with no model name.

Claude Code Desktop shows that label on a local scheduled task when the organization set a model in managed settings and Desktop can't name it in the menu. The name can still be found by running the task once.

On the task's detail page, Beatriz clicks **Run now**, which runs the task at once rather than waiting for its schedule. She then opens that run's session. The row under the prompt box shows the model's name, and she can pass it on to her manager.